Accuracy mattered more than saved time to Jared Sires when he judged his email-drafting tool at Anthropic. Each draft drew current product details from documentation, so answers reflected the most recent release instead of his memory. The time saving was still sizable: he estimated two to three hours daily, and Anthropic's profile of him, dated June 5, 2026, also gives 10–15 hours per week. The tool in question is CLAFTS, short for Claude Drafts, which he built with Claude Code.